**Briefing for administrators: policy changes in Claude Code 2.1.328**

Five changes in Claude Code 2.1.328 affect how an organization's settings apply.

**Auto mode reached two more models on third-party routes.** Auto mode, one of Claude Code's permission modes, became available for Claude Opus 4.6 and Sonnet 4.6 on Amazon Bedrock, Google Cloud's Agent Platform, Microsoft Foundry and the Claude apps gateway. An interactive session with no permission mode starts in it. On third-party providers, plan mode and Bash prompts for these two models were changed to use and offer auto mode, as on newer models, and `disableAutoMode` turns both off.

**Connector denials cover more sessions.** An entry in `deniedMcpServers` written as `claude.ai <name>` now applies to that connector in cloud sessions and self-hosted runner sessions too.

**Embedding apps gained a policy switch.** An app that embeds Claude Code can switch on the policy plugin's `allowManagedModsOnly` option. An admin's managed settings still win over the app's choice.

**Refused calls no longer reach managed `PostToolUse` hooks.** When a call is refused before it runs, the hook does not fire, so it writes no log entry and performs no rewrite, block or stop. Most such calls do go to `PostToolBatch`, with the caveat that nothing there marks them as refused.

**The runner's GitHub access has a new default.** On self-hosted runners, the built-in `gh api` is off by default where settings guard Claude's GitHub tools by name. Passing `--use-anthropic-gh true` turns it on.